**`model_binding_mismatch` can stand alone over an edited history**

`model_binding_mismatch` marks a `thinking` block that the Claude API dropped because the current model cannot read the model that produced it. That model check comes ahead of the prefix check, which looks for changes to the earlier conversation, so an unreadable block never reaches the second test. If one request both switches down, for example from Claude Fable 5.1 to Claude Haiku 5.5, and edits earlier content, `model_binding_mismatch` is its only finding. Setting `prefix_mismatch_behavior` to `"error"` does not change this; the edit goes unreported for that request.